Sometimes a developer wants to look at a Claude Platform session without leaving the terminal, work with it through keybindings, and decide on tool calls when asked to allow or deny them. The Anthropic CLI covers this with an interactive session viewer, started by a command under the beta prefix:

```
ant beta:sessions connect
```